# Four Misconceptions About Claude API Errors in SDK Code

**"A 429 always means too many requests."**
The Messages API also returns 429 when the monthly spend cap has been reached. That response has the error code `enforced_spend_limit_reached`. In the latest Anthropic Python SDK, `except anthropic.EnforcedSpendLimitReachedError` belongs above `except anthropic.RateLimitError`; in that order, the second branch receives only the other 429s. Reversed, the rate limit branch absorbs the spend cap error as well.

**"Once a streaming request returns 200, it has succeeded."**
The 200 goes out as the stream opens, before the response is complete. A failure after that point can't change the status, so the Claude API reports it as an *error event*, an error sent within the stream. The SDK does not retry a request that ends this way.

**"The connection-failure branch covers every lost connection."**
In Python, `anthropic.APIConnectionError` covers errors with no response, such as a network failure or a timeout. A connection that breaks in the middle of a stream produces no error event, and that branch might not catch the error that follows. The SDK error types reference identifies the type to catch.

**"Finding out which error codes a call returns takes trial and error."**
Each SDK method's doc comment lists the class or constant for every error code that the method can return. The complete set of codes is under `ErrorDetails` in the API reference. One caution applies when importing a class: the classes for different codes might live in different namespaces, so a class for another code is not guaranteed to sit beside the spend cap class. Searching the SDK's source code for the class name finds it.